Web search and web fetch tool versions on the Claude API are capability-keyed: old and new versions are all current, and the choice depends on whether you need the added capability. `web_search_20260209` and `web_fetch_20260209` bring dynamic content filtering, which their predecessors lack. `web_fetch_20260309` introduces a cache-bypass option. `web_search_20260318` and `web_fetch_20260318` introduce response-inclusion control.